An MCP server may need more than a workload authorization grant credential's scope provides, and it can ask for extra values through an `insufficient_scope` error. On a self-hosted Claude Managed Agents server, the operator lists which extra values are requestable. Where the OAuth authorization server permits it, those values can then land on any agent's token at the request of any MCP server the entry covers, without human approval. The list is the optional `allowed_step_up_scopes` field of an `agent_identity.wag.authorization_servers` entry.